**Q: I assume a press release from `/draft-content` arrives finished, with quotes and company boilerplate written in. Is that so?**

A: Not entirely. The draft-content skill in the marketing plugin of Anthropic's anthropics/knowledge-work-plugins repository treats several parts as placeholders. For supporting quotes it calls for placeholder guidance, and both the company boilerplate and the media contact are placeholders as well. The rest of the list is a headline that follows press release conventions, a dateline and location, and a lead paragraph covering who, what, when, where and why. The whole document is to use standard press release formatting.